An account may turn up on a rep's calendar with no data behind it in Common Room. The weekly brief is then supposed to state that gap explicitly. External web research is run for the account, and the rep is advised to check with their team for offline context. This handling is prescribed for Claude in the edge cases of the briefing guide for the weekly-prep-brief skill, part of the Common Room plugin in Anthropic's knowledge-work-plugins repository.